A translation agency's developer has a pile of scripts that split a large manual archive into chapters, send each chapter to an inexpensive model for terminology checks, and feed the results to a stronger model for one report. She wants the stronger model to do the planning and dispatching itself.

On Claude Platform, the way to build this is multiagent orchestration in Claude Managed Agents. She configures an orchestrator agent and the subagents it can call, and gives each its own model. The orchestrator plans, dispatches and synthesizes, while lower-cost subagents carry the bulk work. One measured pairing is Claude Opus 5.5 as orchestrator with Claude Sonnet 5.5 subagents. The strategy fits work that fans out across independent files, documents or cases, especially more than one context window of it, which describes chapters that can be checked separately.